A developer at a recipe-planning app uploads her team's verdict on some messages that Anthropic asked them to investigate. She refreshes the bucket for ten minutes, sees no change, and starts writing a script to re-upload the file in a loop.

The script is unnecessary. She is using Enterprise Frontier Safeguards, a beta feature in which a Safety Case asks a team to investigate a set of messages. Her team answers by writing a response file to its Case bucket, the customer-owned bucket that holds these files. In Amazon S3 the path is `review-responses/<case_id>.json`.

Anthropic looks in `review-responses/` on a schedule and does not pick up each file the instant it lands. She should allow a day before expecting the Safety Case to close. After that day, she can open the Safety Case file under `review-cases/` and look at `status.type`.